The Models API is the part of the Claude API that lets a program query a model's limits and capabilities. It covers Claude Fable 5.2, whose model ID on the Claude API is `claude-fable-5-2`. A developer can use it to get this information about Claude Fable 5.2 programmatically instead of looking it up by hand.